Give up on threading, rebuild the thread, or let the exception propagate: a failed continue request on a message thread (the beta Messages API feature that stores a Claude conversation briefly) has these three outcomes. The first two still answer the current turn, through an unthreaded request or through a replay that resends the whole conversation in a new thread. Only unrecognized codes reach the caller. In Python, where `replayed` is true if the previous reply came from a replay and `code` is `error.details.error_code`, the continue request's error handler reads:

```python
if code == "thread_unsupported_request" or (code == "thread_not_found" and replayed):
    threaded = False
elif code not in ("thread_not_found", "thread_already_continued", "thread_continue_in_flight"):
    raise
```